**Two pipeline jobs published the same plugin name at the same moment, and one received a bare 409. Should it give up?**

It should retry with backoff first. In the Plugins API (Claude Enterprise organizations only), a `409` with no `error_code` from `POST /v1/organizations/plugins` has two possible causes. Another upload with the same name to the same marketplace is in progress, which fits your racing jobs. Alternatively, a plugin that the Plugins API does not list holds the name, so a plugin listing without that name does not prove that the name is free.

Put a time limit on the retries. If the `409` persists for more than a few minutes, change `name` in the plugin's manifest and upload under that other name.